To turn a user's list of columns into something structured, Claude records for each column the question a reviewer would ask of the document (`prompt`), a human name (`label`), a stable identifier (`id`) and a `type`. An `options` list is added for `classify` columns, which pick one value from a fixed list.

```yaml
- id: counterparty
  label: "Counterparty"
  type: verbatim
  prompt: "Who is the contracting party other than the target?"
```

These fields make up a column in the schema of the tabular-review skill, from Anthropic's corporate-legal plugin in claude-for-legal.